The `uprof_` ID is the opaque identifier that the Claude API returns when you create a user profile, the Claude Platform record for one end customer. You get it by calling `POST /v1/user_profiles` once per end customer from the code that serves them. Keep the ID, include it on every request you make for that customer, and then check that their requests do carry it. If you reach Claude through a cloud platform, that platform determines how you send the ID and which organization holds your user profiles.